Access Transparency logs when Anthropic personnel access your data, for everything the feature covers, and the record lives in the Compliance API. Companies that offer Enterprise Frontier Safeguards (EFS) to their customers follow a workspace-level set of rules for it. Wherever those rules and the general Access Transparency rules disagree, the workspace-level ones take precedence. They hold on Claude Platform, Claude Platform on AWS, and Claude Models on Google Cloud (Anthropic managed).